While preparing a training session, a research nurse manager realizes her staff think only medical injuries can count as surprise risks in a trial. She needs a broader set of cases to show them. The clinical-trial-protocol skill in Anthropic's anthropics/healthcare repository gives seven examples of unanticipated problems, which are incidents that are unexpected, related or possibly related to the research, and suggestive of greater risk than previously recognized:

- a cluster of similar adverse events suggesting increased risk
- a single serious injury that was not anticipated
- a protocol deviation that increases risk to participants
- a breach of confidentiality
- loss of study drug or device
- a participant complaint about research conduct that raises safety concerns
- an error in the informed consent process affecting participant rights or welfare

Several items, such as the lost device and the consent error, are not injuries, which is the point her staff had missed.